A team building a smart-home controller on the Claude API starts a stopwatch at each request and stops it when text appears. Many commands, such as dimming the lights, begin with Claude calling a tool, so the stopwatch reads late or never stops.

The measure they want is time to first visible output: how long before the first output that a person or the application can use arrives. Two things qualify, the first text or the start of a tool call. Thinking does not qualify, so this measure differs from time to first token, which stops at the first token of any kind.

The fix is to stop the timer on whichever arrives first, text or the beginning of a tool call. The word "visible" covers output that only the application consumes, which is why a tool call counts even though the homeowner never reads it.